Checking who sent a fax and when starts, in Claude, with a clickable list of recent faxes from the authenticated RingEX Phone user's inbox. Picking an entry brings back the sender, the time and the cover-page text, though the cover-page text is read only when available. This two-step fax review belongs to the RingCentral plugin in the Claude marketplace, where the skill is called `fax-inbox`.